A facilities developer at a law office has been asked to connect the conference room system to an internal dashboard. She needs a trustworthy list of the calls she can make and the address to send them to.

The partner-built Zoom plugin in the GitHub repository anthropics/knowledge-work-plugins has that list. Its rest-api skill contains `references/rooms.md`, which describes itself as the authoritative endpoint inventory for the Zoom Rooms API. The file mirrors the official Zoom API Hub OpenAPI document for this product area, so she can trace its entries back to Zoom's own machine-readable description.

She records two addresses:

```
OpenAPI JSON: https://developers.zoom.us/api-hub/rooms/methods/endpoints.json
Base URL:     https://api.zoom.us/v2
```

The paths in the inventory, such as `/workspaces`, are relative to that base URL. For authentication details, `rooms.md` points to `authentication.md`.